document-to-form is a skill in the Paperform plugin for Claude. It turns existing material into an online Paperform form, and it accepts three kinds of input: an uploaded PDF, a document or pasted text. The skill is meant for requests such as "turn this PDF into a form" or "make this paper form online".